A toy maker adds one allowed choice per product launch to the list it uses for labeling Claude projects. The additions have piled up, today's is refused, and the developer wonders whether retrying overnight will help.

The list belongs to a tag key in project tags, a beta feature managed through Claude Platform's Admin API with the header `ce-project-tags-2026-10-09`. Each such list has a limit on active values. When the list is at that limit, the API returns a `400` error with `too_many_listed_tag_values` in `error.details.error_code`.

The list is full, so the developer needs an owner's help. An owner can archive values in claude.ai, for example launches that ended long ago. One caution applies when choosing them: on a key that takes only listed values, sending an archived value returns `tag_value_not_on_list` until an owner restores it.